**A script that sometimes never finishes**

Bashir's nightly Python job chats with an inventory agent, and some mornings he finds it still waiting. His loop exits only when the agent pauses for the one reason he expected, and it keeps listening in every other case.

Sessions in Claude Managed Agents (public beta) are event-driven: the application sends a message and reads a stream of events until the session goes idle. The loop should break on `session.status_idle` for any idle reason, so that an unexpected `stop_reason` such as `requires_action` cannot hang it. It should also break on `session.status_terminated`.

With `stream` opened by `client.beta.sessions.events.stream(session_id)` in the Anthropic Python SDK, the loop becomes:

```python
for event in stream:
    if event.type == "agent.message":
        for block in event.content:
            if block.type == "text":
                print(block.text)
    elif event.type == "session.status_idle":
        break
    elif event.type == "session.status_terminated":
        break
```

Bashir removes his check on the idle reason and keeps both exits.